After every response, Claude Code normally shows how long the turn took, for example "Cooked for 1m 6s · done 6:05 PM". To remove that line, turn off **Show turn duration** in `/config`, or put `"showTurnDuration": false` in a user, project, local or managed settings file. The message is on by default because the Boolean starts as `true`. One leftover can affect what you see: if none of your settings files mentions `showTurnDuration`, Claude Code uses a value stored in `~/.claude.json` by an older version.